**Strict tool calls at `schema_enforcement_failed`**

`schema_enforcement_failed`, a Claude API stop reason on models later than Claude 5.5, affects which strict tool calls (calls to tools marked `strict: true`) appear in the response. A strict call that doesn't match its schema is left out, and so are the calls after it. Calls that came earlier can stay. On a stream, the block of the failed call can stay open. Don't run the calls that remain; discard the response.